**Prefix check keeps failing, but diffs of my prompts show nothing. Where else should I look?**

Look at the code that handles Claude's responses. On models with preserved thinking, such as Claude Sonnet 5.5, each response's `content` array must go back whole and in order (a turn holding a `fallback` block has its own rule). Three kinds of code tend to break that:

- **Serializers** that drop unfamiliar block types, or reorder, merge, or split blocks. This changes what precedes every later block.
- **Filters** that skip thinking blocks that look empty. Skipping all of them loses that reasoning, and skipping some leaves a gap that invalidates the thinking after it.
- **Homemade stream parsers** that drop a thinking block that received no text. The SDK's stream helpers keep such a block.